**Q: What can I actually do to one specific user through Zoom's SCIM2 endpoints?**

Four things, each with its own method on `/scim2/Users/{userId}`. The SCIM2 reference in the Zoom Plugin for Claude, in Anthropic's knowledge-work-plugins repository, lists these methods and operation IDs for the Zoom SCIM2 API:

```
GET    /scim2/Users/{userId}    userSCIM2Get
PUT    /scim2/Users/{userId}    userSCIM2Update
PATCH  /scim2/Users/{userId}    userADSCIM2Deactivate
DELETE /scim2/Users/{userId}    userSCIM2Delete
```

GET fetches the user, PUT updates the user, PATCH deactivates the user, and DELETE deletes the user. Deactivating and deleting are therefore separate operations with different methods and different operation IDs.